The Keyword Research Skills plugin by Automations.app provides, according to its Claude marketplace listing, 12 read-only keyword research skills for SEO (search engine optimization) and PPC (pay-per-click advertising). The listing names their tasks as discovering keywords, analyzing search intent and SERPs (search engine results pages), clustering topics, finding content gaps, assessing difficulty, prioritizing and reviewing negatives.